While reviewing a pull request, a team lead notices that a junior engineer copied a meeting-room path out of a sample workflow. He wonders which file the team should trust for the exact spelling.

The Zoom plugin's Rooms API reference, `rooms.md` in the rest-api skill of anthropics/knowledge-work-plugins, settles it. The reference says that its endpoint methods and paths are generated from the official Zoom API Hub `paths` object, and that the file is for endpoint discovery and inventory. About the neighboring folder it says: "Use `../examples/` for orchestration patterns, not as the canonical source of path names."

The lead therefore asks the engineer to check each method and path against `rooms.md`, for instance `POST /workspaces/events`. The examples folder remains useful for seeing how several calls are arranged into a flow.